Storage of thinking blocks follows a two-tier rule on the Claude API. A thinking block is the part of a response that holds a summary of the reasoning Claude did before answering. During a tool loop, where Claude calls tools and continues from their results, the application must keep these blocks and send them back for the whole loop. In turns outside a tool loop, returning them is a recommendation rather than a requirement. The reason for the recommendation is that the models that keep earlier thinking blocks use that reasoning.